**Reaching claude.ai users on every plan with a plugin**

A Claude plugin becomes discoverable on claude.ai to users of the Free, Pro, Max, Ultra, Team and Enterprise plans when it is published. Reach differs by app: paid-plan users can additionally add the plugin in Cowork and use it in Claude Code, which Free users can't. The channel that provides this audience is Anthropic's directory, and submissions to it go through the developer portal, found at https://claude.ai/directory/manage.